A session budget limits cost in self-hosted Claude Managed Agents, but it is not a hard cap for dynamic workflows, the beta feature in which an agent's script starts many agents. When the session reaches its budget, each running agent still finishes its current model request. A workflow run can therefore spend several times a small budget. Budget amounts are expressed in cents, so "500" is $5.